**When background watches need v2.1.310 or Git Bash**

On Windows, Claude Code can run background watches only if Git Bash is installed. A separate condition concerns the version. With feature-flag fetching off, you need Claude Code v2.1.310 or later when running on Microsoft Foundry, Google Cloud's Agent Platform, Claude Platform on AWS, or Amazon Bedrock, and also when either `CLAUDE_CODE_DISABLE_NONESSENTIAL_TRAFFIC` or `DISABLE_TELEMETRY` is set. Both conditions are requirements of the Monitor tool.